The reviewing agent for a solar-panel monitoring dashboard is told in its prompt to look and not touch. Its developer would prefer that it simply had no means of editing or running anything.

Claude Managed Agents (beta) configures this per agent, in the `agent_toolset_20260401` entry of `tools`. The approach is to switch the whole toolset off by default and then name the few tools to switch back on. With the Python SDK:

```python
tools=[{"type": "agent_toolset_20260401",
        "default_config": {"enabled": False, "permission_policy": {"type": "auto"}},
        "configs": [{"name": n, "enabled": True} for n in ("read", "glob", "grep")]}]
```

`"enabled": False` in `default_config` disables everything not listed, and `configs` re-enables `read`, `glob` and `grep` individually. Passed to `client.beta.agents.create(...)` for the reviewer, this leaves it read-only. In a multiagent session each agent's tools come from its own config, so the lead's broader toolset is unaffected.